Inference hooks draw a line between model calls that Anthropic-run features make and related work that a user starts. In a Claude Enterprise organization, the AI security server doesn't receive Claude Security's hosted repository scans (beta), Code Review's reviews of GitHub pull requests (research preview), or the calls that build smart reports. It does rule on the user-driven counterparts:

- a session opened to fix a Claude Security finding
- the Claude Security plugin in Claude Code
- `/code-review` run locally in Claude Code
- what a user types or uploads when creating a smart report